**Forum thread: PHP client builds fine, then every call returns 403**

*Question.* I'm calling Claude Platform on AWS (the Anthropic-operated service, not Amazon Bedrock) from PHP. This line runs without complaint, but my first request gets a 403. Did my workspace ID fail to load?

```php
$client = new Anthropic\Aws\Client(awsRegion: '...', workspaceId: '...');
```

*Accepted answer.* It loaded. Had the workspace ID or the region been missing, that line would have thrown and nothing would have left your machine. A 403 proves the opposite case: the request arrived at the server. Two causes are worth checking.

The first is a workspace ID that is present but wrong. Compare it with the Claude workspace you intend to use.

The second is permissions. The principal, meaning the AWS identity whose credentials signed the request, may lack an IAM action that the call requires. Before editing any policy, work out which principal that really is. The client follows the standard AWS precedence chain:

1. credentials passed explicitly to the constructor
2. `AWS_ACCESS_KEY_ID`, `AWS_SECRET_ACCESS_KEY` and `AWS_SESSION_TOKEN` in the environment
3. the shared profile
4. an assumed role or instance metadata

Your constructor passes no credentials, so the search starts at step 2. Keys left in the environment would take precedence over the profile or role you granted permissions to.

*Comment.* One exception for anyone testing the same setup with the `ant` CLI: it has no client to construct, and a missing workspace ID doesn't throw there. Run `ant auth status` to confirm.